# Code Review: A First Custom Skill for Claude (Anthropic Python SDK)

A custom skill is a folder of instructions and files that teaches Claude an organization's methods. This pull request adds one, along with an upload script.

**Submitted `SKILL.md`:**

```markdown
---
name: Financial_Ratios
---

Calculate ratios.
```

**Submitted imports:**

```python
from anthropic import Anthropic
```

**Comment 1: the `name` field.** The value must be lowercase alphanumeric with hyphens and no longer than 64 characters. Capitals and underscores fall outside that format, so use `financial-ratios`.

**Comment 2: missing `description`.** The YAML frontmatter has two required fields, and this is the second. Add a brief description of what the skill does, within 1024 characters.

**Comment 3: thin instructions.** The markdown body has to give Claude clear guidance, examples of usage, and any constraints or rules. There is room to expand, as the recommendation is to stay under 5,000 tokens.

```markdown
---
name: financial-ratios
description: Calculates financial ratios using the team's method.
---

## Guidance
Compute each ratio from the supplied statements.

## Example
Current ratio = current assets / current liabilities.

## Rules
Round results to two decimal places.
```

**Comment 4: the stray `notes.md`.** Extra markdown at the top level is allowed in any quantity, and `EXAMPLES.md` or `REFERENCE.md` would be reasonable additions. However, the Claude Cookbook notebook published October 15, 2025 says every root-level `.md` file is available to Claude when the skill loads, whatever its name. Delete the draft notes unless Claude should read them.

**Comment 5: missing import.** The script passes the folder through `files_from_dir`, which lives in `anthropic.lib`:

```python
from anthropic import Anthropic
from anthropic.lib import files_from_dir
```